Reading digests from the registry could leave you with an older MCP tunnel release for Claude Enterprise, and cosign would still accept its signature, since older signed releases also pass. A successful check therefore doesn't prove which release you have. For both the verification and the image builds, use the chart version and the three `sha256:` digests listed on the MCP tunnel releases page.